The webinar "How to control costs and show ROI for Claude Code on Google Cloud", available on demand on claude.com, includes data accuracy among its topics. It covers keeping cost data and access data accurate at the infrastructure level. The stated aim is that the numbers an organization reports reflect what is happening across every developer's session.